# Questions and Answers: Grouping and Ordering Token Usage in the Claude API

**Which Claude API call breaks token usage out by dimension?**

The call is "Get Token Usage By Dimension", a beta organization analytics endpoint. Its method is GET and its path is `/v1/organizations/analytics/usage`. It covers token usage across a date range.

**What shows which dimension values a usage row belongs to?**

That is the job of the `BetaAnalyticsUsageGroup` object. For one usage row, it carries the values of the dimensions by which that row is broken out.

**Why would a value in `BetaAnalyticsUsageGroup` be null?**

Null is what a value holds whenever its dimension is absent from `group_by[]`. Suppose `group_by[]` contains one dimension. The values for all the other dimensions in the group object are then null, and only the listed dimension can have a non-null value.

**How many values does `BetaAnalyticsUsageOrderBy` allow, and what are they?**

It allows five. They are `"time"`, `"requests"`, `"total_tokens"`, `"output_tokens"` and `"uncached_input_tokens"`.

**Can usage ordering be expressed with something other than a token count?**

Two of the `BetaAnalyticsUsageOrderBy` values have names that do not mention tokens: `"requests"` and `"time"`. The other three each end in `_tokens`.

**How do the group type and the ordering type differ?**

`BetaAnalyticsUsageGroup` is an object attached to the idea of a single row, and whether its values are null depends on `group_by[]`. `BetaAnalyticsUsageOrderBy` is a set of five string values.